A Claude API turn can finish without the model's output ever conforming to the schema. Running tools after such a turn is the wrong move for a manual tool loop, which should report a failure instead, for example with `raise RuntimeError("output never matched the schema")` in Python. The condition shows up on the completed message, where `response.stop_reason` has the value `schema_enforcement_failed`.